**Claude Code's credential store and Claude Desktop on 3P**

Claude Code's own credential store holds two kinds of data from Claude Desktop on third-party (3P): sign-ins to plugin servers made in **Code**, and secret plugin settings entered in **Code**. Claude Code in the terminal uses the same store. A full reset of the device's 3P state leaves this data in place unless you remove it separately.